**`failed` storage status: how to restart verification**

The `failed` status of a region's customer-owned storage, in the Claude API's beta Google-managed data controls for Claude on Google Cloud's Agent Platform, means that the region has stopped retrying verification of the configured Cloud Storage bucket. Verification restarts when you send the region a bucket again. A different bucket is not required, because the same one is accepted. The region's `failed_checks` array shows which checks the last reported attempt failed.